Before adding a token-spending level to a request, check the model ID. On the Opus side, `claude-opus-4-5-20251101`, `claude-opus-4-6`, `claude-opus-4-7`, `claude-opus-4-8`, `claude-opus-5`, `claude-opus-5-5` and `claude-opus-5-6` qualify. The Sonnet IDs are `claude-sonnet-4-6`, `claude-sonnet-5`, `claude-sonnet-5-5` and `claude-sonnet-5-6`, and the Haiku ID is `claude-haiku-5-5`. Also included are `claude-mythos-preview`, `claude-mythos-5`, `claude-mythos-5-1`, `claude-mythos-5-2`, `claude-fable-5`, `claude-fable-5-1` and `claude-fable-5-2`. Each of these models supports Claude Platform's effort parameter.